Which part of the prompt changed between one Claude API call and the next? That question is central when a prefix that should be cached keeps missing. Rather than comparing requests by hand, a developer can have the API do the comparison of back-to-back requests and name the part that diverged. This capability is cache diagnostics, and it automates much of the usual prompt caching troubleshooting.